No `fs` import and no encoding step are needed when the picture for a Claude API vision request already has a web address. The TypeScript code simply names that address within a `type: "image"` content block. What makes this work is setting the block's `source` to `{ type: "url", url: "https://example.com/image.png" }`.

```typescript
const response = await client.messages.create({
  model: "claude-opus-5-6",
  max_tokens: 16000,
  messages: [{
    role: "user",
    content: [
      { type: "image", source: { type: "url", url: "https://example.com/image.png" } },
      { type: "text", text: "What colors dominate this picture?" },
    ],
  }],
});
```